`verify`, on the webhooks resource at `client.beta().webhooks()` in the Rust SDK, takes an incoming Claude Managed Agents (beta) webhook delivery and does two jobs. It checks the delivery's signature and its timestamp, and it hands back the parsed event. Its first argument has to be the request body in raw form, and its second is the request headers.

```rust
let event = client.beta().webhooks().verify(&body, &headers)?;
```

Among the cloud platform clients, only `platforms::aws` and `platforms::google_cloud` have the Managed Agents methods.